# Code Review: A Block Filter in a Python Tool Loop for Claude

The change under review prepares history for the Claude API with thinking on. Here `content` is the assistant message's list of blocks, as Python dictionaries.

```python
kept = [b for b in content if b["type"] in ("thinking", "tool_use")]
messages.append({"role": "assistant", "content": kept})
```

**The filter discards `redacted_thinking`.** Keeping `thinking` blocks while removing `redacted_thinking` blocks leaves the turn incomplete and can return a 400 error. Editing, reordering, or dropping some blocks from a run of thinking blocks returns a 400 error.

**Removing all thinking is not a fix.** Narrowing the filter to `tool_use` alone may produce no error, but Claude then loses the reasoning behind its call.

**The filter also discards `text`.** A remark that Claude makes before a tool call arrives as a `text` block or, on some models, as a progress update inside a `thinking` block. The assistant message has to go back whole in both cases.

The requested version appends the content untouched and follows it with the result:

```python
messages.append({"role": "assistant", "content": content})
call = next(b for b in content if b["type"] == "tool_use")
messages.append({
    "role": "user",
    "content": [{
        "type": "tool_result",
        "tool_use_id": call["id"],
        "content": "20°C, sunny",
    }],
})
```

For a single `get_weather` call, the history now reads as the user's question, the assistant's `thinking` block with its `signature` followed by the `tool_use` block, and a user message whose `tool_use_id` matches the call's `id`. Every `thinking` and `redacted_thinking` block keeps its original order, which matters because Claude resumes the same response from that reasoning. The tool runner is an alternative that returns these blocks without handwritten code.